**My agents now use the memory store that a Claude Managed Agents dream produced. Will archiving the dream break them or lose its record?**

Neither happens. A dream (research preview) is the job, and its output memory store is a separate resource. Archiving the dream does not touch that store, which you manage on its own through the Memory Stores API.

The dream's record survives too. An archived dream drops out of default list responses, but you can still read it by ID, as in this Python SDK example:

```python
client.beta.dreams.archive(dream.id)
dream = client.beta.dreams.retrieve(dream.id)
print(dream.status)
```

The dream has to be `completed`, `failed` or `canceled` before you archive it, and archiving can't be reversed.